A developer running a recipe-publishing site rewrote the prompt of the agent that checks ingredient quantities, yet the coordinating agent kept handing work to the old checker. Nothing was broken. In Claude Managed Agents (beta, header `managed-agents-2026-04-01`), multiagent orchestration lets one lead agent hand work to saved agents named in its `multiagent` block, in the `predefined_agents` lists under `subagents` and `workflows`.

The lead agent's configuration, including those lists, is snapshotted when the lead is created or updated. Each referenced agent stays pinned to the version resolved at that moment, and later edits to its definition are not picked up. The recipe coordinator was saved while the old checker was current, so it still points there. It uses the rewritten checker only after the lead itself is updated with a list that references the newer version.